Bash sandboxing in Claude Code is suited to catching accidents. A command that Claude runs can unintentionally delete files in the wrong folder or download a script from an unfamiliar website. With the sandbox on, such a command can fail rather than change files outside the folder you started Claude Code in or connect to a website you haven't allowed. Sandboxed commands face these limits regardless of how they were approved, whether you approved them yourself or auto mode, the permission mode that can approve commands without asking you, did so.